When a principal on Claude Platform on AWS cannot list workspaces or work with user profiles even though the right actions appear in its IAM policy, the `Resource` element is worth checking. A workspace ARN there grants none of those permissions, because they apply at account scope and require `Resource: "*"`. The rule covers `ListWorkspaces` and all six profile actions: `CreateUserProfile`, `GetUserProfile`, `ListUserProfiles`, `UpdateUserProfile`, `DeleteUserProfile`, and `CreateUserProfileEnrollmentUrl`.